`worktree.baseRef` is the Claude Code setting that picks the base for new git worktrees, the separate working directories used for parallel sessions. It takes one of two values. With `"fresh"`, the default, a worktree branches from the repository's default branch on the remote, usually `main`, and begins as a clean tree matching the remote. With `"head"`, it branches from your current local `HEAD` and so includes your unpushed commits. When used from inside a worktree, `"head"` resolves to that worktree's own `HEAD`.